A managed settings file placed in a runner image is read by Claude Code cloud sessions when those sessions run in a self-hosted environment. The file in the image is not automatically the source that takes effect. Claude Code has rules for how it combines managed sources, such as this file and the organization's server-managed settings, and those rules determine when the runner image's file applies.